In one channel an organization may want Claude to speak up often and act with more independence, and in another to chime in less and do less on its own. Both are possible, since the work Claude takes on, its frequency of chiming in and its autonomy are decided per channel. Claude Tag offers this control to Team and Enterprise accounts in workspaces such as Slack.